The finance manager at a car-wash franchise needs to see the new "kiosk-assistant" Claude workspace, so a developer writes a Terraform membership entry for her. The API rejects the request. Her organization role is billing.

No entry is needed. Organization admins and billing members already hold a role in every workspace, and the API rejects both adding them to a workspace and removing them from one. In the Anthropic Terraform provider, `anthropic_workspace_member` is meant for people with an organization role such as user or developer.

The developer drops the finance manager's entry from the configuration and keeps `anthropic_workspace_member` resources for the two engineers whose organization role is developer. The same limit works in reverse: if someone later asks to take an organization admin out of that workspace, this resource can't do it either.